**Q: Our platform engineers and our contractors need different Claude Code policies. Are we stuck with one set of managed settings for the whole company?**

Not on an Enterprise plan. There, server-managed settings, which Claude Code fetches from Anthropic's servers, can give each group of members its own configuration instead of a single organization-wide one. The exception is organizations with HIPAA enabled, where group configurations aren't available yet.

The groups have to exist before you attach a configuration to them. A group can either be synced from your identity provider through SCIM or be a custom group that you manage in the admin console. You would need one group for the platform engineers and another for the contractors.